The cold-start interview skill in Anthropic's legal-clinic plugin tells the professor "There's no right answer" on supervision style. The choice among formal review queue, configurable flags and lighter-touch depends, it says, on the students' experience level, the caseload and how the professor already runs supervision. When the professor picks the formal queue or configurable flags, the skill goes on to capture what should trigger a flag. It suggests court filings, any mention of a deadline, and topics like domestic violence, immigration status or criminal exposure.